**I assumed the browser toolset only works from screenshots. Is that all the model gets to look at?**

`screenshot` is one member among several. In the Claude Messages API, the browser toolset (`browser_toolset_20260801`) is a single `tools` entry that declares a family of members, and alongside `screenshot` and `zoom` that family has `find`, `read_page`, `get_page_text`, `read_console` and `read_network`.

Each of these seven has its own key in the entry's `configs` object, where per-member overrides go. Being part of the toolset doesn't tell you whether a member is on, though: whether it is offered to the model by default is set per member. A member with no key in `configs` follows its own default, and a disabled member is removed from the schema the model receives.